# Briefing: Where the Claude Managed Agents self-hosted sandbox examples went

Claude Managed Agents is Anthropic's hosted runtime for stateful, tool-using agents. A developer defines an agent and a sandboxed environment once, then runs them in sessions that persist files, tool state and conversation across turns. Anthropic's examples for self-hosted sandboxes used to sit in the anthropics/claude-cookbooks repository at `managed_agents/self_hosted_sandboxes`. They now live in anthropics/claude-quickstarts at `managed-agents/self-hosted-sandboxes`.

**Why they moved.** The two repositories divide material by kind. Runnable apps belong in claude-quickstarts, and claude-cookbooks keeps the notebook demos. The self-hosted sandbox examples are runnable apps rather than notebooks, so they went to the quickstarts repository.

**What stayed the same.** The design carried over intact. A self-hosted environment is a work queue, and the user's own compute claims sessions from that queue. Someone who set up the cookbook version already knows this shape.

**What happened to the documentation.** Two files did not survive the move: `docs/usage-guide.md` and `docs/upgrade-guide.md` are gone. In their place, the README for each provider serves as that provider's own runbook. It covers four steps: setting up, deploying, registering the webhook and testing.

**How to reach the old code.** The final version that lived in claude-cookbooks is at commit `a4b0d89`, under `managed_agents/self_hosted_sandboxes`. The full address is:

```
https://github.com/anthropics/claude-cookbooks/tree/a4b0d89061bc65769fea7947c080b3b11d938515/managed_agents/self_hosted_sandboxes
```

The current code is at:

```
https://github.com/anthropics/claude-quickstarts/tree/main/managed-agents/self-hosted-sandboxes
```